An earlier SDK version on Amazon Bedrock `bedrock-runtime` leaves a request unattributed to its end customer unless you put `user_profile_id` into the request body by hand. Each language has an option for it. In Go, use `option.WithJSONSet()`; in Java, `.putAdditionalBodyProperty()`; in Rust, `.extra_field()`; in C#, `MessageCreateParams.FromRawUnchecked()`; in PHP, `extraBodyParams`; in TypeScript, `body`; and in Ruby, `request_options: {extra_body: {...}}`. Outside those languages, the option is called `extra_body`.